Finding the tokens attributed to a particular person's use of Claude in Slack, called Claude Tag, takes that person's Slack user ID, such as `U0123ABCDEF`, since a claude.ai user ID is the wrong identifier for this lookup. In the legacy Claude Enterprise report `GET /v1/organizations/analytics/usage_report`, the ID goes in `claude_tag_user_ids[]`, and `group_by[]=claude_tag_user_id` gives each user separate values. The filter leaves out everything outside Claude Tag, along with any Claude Tag usage that is not attributed to one user.

```http
GET /v1/organizations/analytics/usage_report?starting_at=2026-03-01T00:00:00Z&claude_tag_user_ids[]=U0123ABCDEF&group_by[]=claude_tag_user_id
```